`/claude-api` is a command that lets Claude help move code to Claude Fable 5.2, whose model name is `claude-fable-5-2`. One instruction migrates an existing project:

```text
/claude-api migrate this project to claude-fable-5-2
```

A second instruction asks for a report of what the move would break and tells Claude to leave the code as it is:

```text
/claude-api list what breaks moving to claude-fable-5-2. Don’t edit code.
```